Tomás wrote a maintenance script that swaps out the secret used to sign his company's incoming event notifications. The script checked the status code, saw 200, and threw the body away. He planned to look the new value up afterward with another call, and now he cannot find one.

No such lookup exists in the Claude API. When an organization webhook endpoint's signing secret is regenerated with `POST /v1/organizations/webhooks/{webhook_endpoint_id}/regenerate_signing_secret`, the new secret comes back in that single response, in the field `signing_secret`, and no other response returns it. The old secret has already stopped working, so Tomás's script should read `signing_secret` from the body and save it before exiting.

Organization webhook endpoints are a beta feature. Requests carry `anthropic-beta: webhooks-2026-10-07`, Anthropic enables the feature per organization, and it is unavailable where HIPAA readiness is enabled.